A busy deputy general counsel dislikes tools that answer a clear request with a menu of options. She uploads an amended license agreement and types, "how did termination change".

Under the amendment-history skill of the commercial-legal plugin in Anthropic's claude-for-legal repository, Claude is told to work out the mode from her words. The skill has two modes, a summary of all changes and a trace of one provision. Because she named a provision, Claude goes straight to the trace; had she named none, it would run the summary. Claude is to ask which mode only when a request is genuinely ambiguous, and then with one question:

> "Summary of all changes across the contract, or trace a specific provision — like indemnity, liability, or termination?"